A product manager about to order packaging wants one sentence in writing saying that a competitor's name poses no problem. The `/ip-legal:clearance` trademark skill in Anthropic's claude-for-legal repository will not supply it: Claude is told never to conclude "not confusingly similar." When uncertain, it writes "Similar marks found — confusion assessment required before adoption." or "Factors cut both ways; attorney judgment required." Reporting "no similar marks found in the databases searched" is allowed only if a real search was run. Without database access, Claude instead gives a fallback statement that begins "No database search was run." The skill is a first-pass triage rather than a clearance opinion, and it warns that clients have been sued over marks that passed a knockout search.